# Tracing one message between two Claude Desktop sessions

You are in a database session in the Code tab of Claude Desktop and type: "tell the payments session the schema changed". Here is the path the message takes.

**1. Finding the target.** By default, Claude sees the 20 most recently active sessions and skips archived ones unless you ask for them. The database session itself is never listed, since it's the one you're asking from.

**2. Is the payments session archived?** If so, Claude can't deliver to it. Claude tells you when a message doesn't go through.

**3. Inbound controls.** Claude Code checks the message against the payments session's inbound controls. Setting `crossSessionInbound` to `refuse` there makes Claude Code drop the message and report the refusal to the Claude desktop app. This check applies even if the payments session doesn't have cross-session messaging, the separate feature that lets Claude message your other Claude Code sessions. Before v2.1.234, Claude Code dropped every message of this kind to a receiver without that feature.

**4. Timing.** If the payments session is in the middle of a task, Claude Code holds the message until the current work finishes.

**5. Display.** The message shows up as a card carrying the database session's title and a link back to it.

**6. Action.** Claude Code quotes the message and attributes it to the database session. Claude, acting on it in the payments session, remains bound by that session's own permission settings.

**7. Reply.** The receiving Claude can answer, and Claude Code delivers the reply back the same way.